**Knowing exactly what the model sees for a custom tool**

When a tool's definition is derived from Python type hints, the version shown to the model can differ from what the author expected. The Claude Agent SDK avoids this by having developers declare each schema themselves. Teams migrating from the OpenAI Agents SDK typically write more boilerplate per tool as a result, and less elsewhere. Finished tools are packaged as an MCP server that runs inside the application's own process and are handed to the agent through `ClaudeSDKClient`. In Python, the pieces involved are `@tool` for each definition and `create_sdk_mcp_server` for the bundle.